RPG Maker Helper, the Claude marketplace plugin by oasis-b for RPG Maker MV and MZ projects, includes one skill and five commands. The skill is named `rpg-maker-helper`. The commands are:

```
/bug-hunt
/explain-map
/plugin-audit
/trace
/world-map
```

They handle, in that order, finding bugs, walking through one map, checking RPG Maker plugins, tracing an element through the game, and diagramming all maps.